# Design Note: How Outside Information Reaches Claude Code

A team planning its Claude Code setup should sort tasks by where the needed information lives, because some prompts have a connection prerequisite.

**A file you have.** Drag it into the prompt or @-mention it. With `@reports/q1-signups.csv`, Claude Code can summarize key patterns as an HTML page with charts. With `@ads-performance.csv`, it can find underperforming headlines and generate 20 new variations under 90 characters.

**An issue tracker.** Finding a ticket and opening a pull request that implements it requires the tracker to be added as a claude.ai connector or MCP server. After that, this works: `find the ticket about the login timeout in our issue tracker and open a PR that implements it`.

**A data warehouse or log store.** Plain-English log queries carry the same requirement, a claude.ai connector or MCP server. Claude Code then writes the query, runs it, and says what stands out, for example across all failed logins for the auth service over the past 24 hours.

**An incident.** The prompt supplies the symptom and the places to look:

```text
the checkout endpoint started returning 500s an hour ago. check the logs, recent deploys, and config changes, then tell me the most likely cause
```

**Setting up connections.** Claude Code can be asked in plain language to connect a tool:

```text
connect our error tracker via MCP so you can read its stack traces directly
```

Other automation is requested the same way. A skill handles a recurring task, such as a `/precommit` skill that runs the linter and tests and then drafts a commit message. A hook handles repeat behavior, such as running prettier after every edit to a `.ts` or `.tsx` file.